**Q: Terminal, desktop, browser: which ways of running Claude Code work in a Claude Enterprise org that uses CMEK?**

Each one behaves differently under customer-managed encryption keys (CMEK):

- **CLI:** Encrypted with your key, including message content.
- **Claude Code Desktop:** Off by default. An owner can turn it on for local sessions on the Claude Code page under **Organization settings** in claude.ai, at claude.ai/admin-settings/claude-code.
- **Claude Code on the web:** Off. Members can't start new sessions, and that holds even if an owner turns the product on.

If a developer reports that Claude Code Desktop is unavailable, an owner can fix it with that setting. Enabling the web product won't let members start new sessions there.